# Troubleshooting: API keys on computers that follow the Enterprise Admin Console

These entries cover Claude Code in the terminal on computers with managed settings, the settings that an admin deploys to the computer, kept beside the Enterprise Admin Console.

**Claude Code won't start when a key is present.** Look for `forceLoginOrgUUID` in the managed settings. It blocks every session that has `ANTHROPIC_API_KEY`, `ANTHROPIC_AUTH_TOKEN`, or `apiKeyHelper`. Where developers need one of them, remove it and list your organization in `allowedAdminConsoleOrgUUIDs` (Claude Code 2.1.336 or later).

**It still refuses after that change.** Check for `forceLoginMethod`. No value of it is compatible with an Anthropic API key, so take the setting out entirely.

**It worked before, and now even a valid key doesn't help.** The developer's sign-in to the organization may have ended. On a computer with `allowedAdminConsoleOrgUUIDs`, Claude Code doesn't fall back to the key in that state. It doesn't start until the developer takes one of the steps for an ended sign-in.

**Claude Code runs, but requests don't use the key.** That is expected for a signed-in developer. The computer follows the console, and while Claude Code uses your connection (the provider or gateway on the console's **Connection** page), requests go there without the key. When Claude Code doesn't use your connection, a key for the Anthropic API remains unused, although a key paired with an address that's set on the computer does work.

**You can't tell whether the console applies.** Have the developer sign in and run `/status`. Read the **Setting sources** row and look for `Enterprise managed settings (remote)`.